**Getting Claude Tag the repositories, connectors, or instructions a channel needs**

A team working in a Slack channel shared across its organization's workspaces will find Claude Tag limited to organization defaults. There are two ways to give Claude more. One is to put the needed repositories, connectors, or instructions on the **Slack** page, keeping in mind that this page applies in every workspace. The other is to work in a single-workspace channel, where each request follows that channel's configuration and Claude posts no multi-workspace notice.